**From Haiku 5.5 to Mythos 5.2: who can click through a site**

One Haiku model (Claude Haiku 5.5), three Sonnet models (5, 5.5, 5.6), four Opus models (4.8, 5, 5.5, 5.6), three Fable models (5, 5.1, 5.2) and three Mythos models (5, 5.1, 5.2) can read and act on webpages in a browser you run. That set applies to Messages API requests on Microsoft Foundry (hosted on Anthropic), on both the Google managed and Anthropic managed versions of Claude Models on Google Cloud, and on the Claude API. The feature that these models share is the browser use tool, `browser_toolset_20260801`.